No code is needed to tell Claude Haiku 4.5 or Claude Sonnet 4.5 how much context it has used. The Claude API inserts that information without any opt-in, for example in this update that follows a tool call:

```xml
<system_warning>Token usage: 35000/200000; 165000 remaining</system_warning>
```

A developer should not write such a tag into a request, since supplying it is the API's job. The automatic mechanism is context awareness, which exists on those two models only.